The launch checklist for a genealogy-research service counts only HTTP calls. About forty Claude Managed Agents (beta) sessions will be created per minute, comfortably below the limit of 300 creates, so the developer marks capacity as solved. Each session then reads long archive transcriptions and writes long reports.

The checklist is missing a line. Managed Agents endpoints have per-organization requests-per-minute (RPM) limits, which are separate from the Messages API token limits. Those RPM limits govern calls to the endpoints. Model inference inside a session still draws from the organization's standard ITPM and OTPM limits, meaning input and output tokens per minute.

Planning therefore takes two estimates. One compares endpoint calls with the RPM limits. The other adds up the tokens that running sessions will consume and compares them with the organization's ITPM and OTPM.